**Why a session is waiting on your code**

A Claude Managed Agents (beta) session can stop at a point where Claude has asked for an operation that it does not perform on its own. What it produced is a structured request. The work itself is your code's job, and afterward the outcome must be sent back to the session. An application that defines such operations therefore needs logic to receive each request and reply to it. This request, run and return sequence is how a custom tool, meaning a tool that you define, gets called.